# Memo to prompt authors: our research assistant on Claude Sonnet 5.5

Analysts use this assistant to draft reports and follow its work as it runs. Please apply four changes to the prompts and tools you maintain.

**Stop discouraging tools.** On chat and knowledge-work tasks, Claude Sonnet 5.5 sometimes relies on training knowledge where a web search would reveal that a detail has changed. Before adding anything, remove phrases such as "minimize tool calls" and "only use tools when strictly necessary." Research and support products are where stale details matter most.

**Tell the model when to search.** Because our product provides a search tool, add this to the system prompt:

```text
Use the search tool to check specifics that may have changed since your training, such as what is allowed, required, or charged, even when you feel confident. For researched work such as a report or a comparison, gather current sources rather than writing from your training knowledge.
```

**Let findings surface early.** Cut any line that postpones updates, for instance "hold all findings for the final response." To get updates at fixed moments, request them in the system prompt: a line about the coming action ahead of the first tool call, and a short recap to close. Claude Sonnet 5.5 complies with such instructions, and they help most when a person stays in the loop.

**Provide a channel for exact wording.** The model's longer notes between tool calls return as progress-update `thinking` blocks, from which users see summaries. A question for the analyst or a code snippet has to appear verbatim, so give the model a tool that sends the user a message and instruct it to use that tool for such content only. Declare it in the session's opening request, which keeps the `tools` list unchanged from then on.